**My understanding is that a session reads its credentials once at startup, so after rotating a key I have to kill and recreate every session. Correct?**

That isn't how Claude Managed Agents (beta) works. Credentials stored in vaults, the per-user credential collections attached through `vault_ids`, are re-resolved periodically. This occurs during a session and also during the vault's lifecycle.

As a result, three kinds of change reach sessions that are already running, with no restart: rotating a credential, archiving it, and deleting it. If you update a secret value, the live session picks up the new one through re-resolution. Keep in mind that the process is periodic, so don't write code that assumes the change lands at the exact moment your update call returns.